**Isn't Claude Tag just a chatbot in Slack? I don't see how it could produce anything beyond text.**

It does more than chat. Every Claude Tag session runs in an ephemeral sandbox, a real but temporary working environment in the cloud. There Claude can read documents, run code, build charts, and open pull requests. The sandbox runs the same engine that powers Claude Code on the web, Anthropic's agent for writing and running code, which is why the results are working artifacts instead of conversation alone. What lands in your thread can be an answer, but it can just as well be a doc, a chart, or a pull request.